A DevOps contractor has an afternoon to stand up a law firm's regulation-watching agent and needs to know which variables to set and how to tell the agent what to do once it exists.

The Reg Monitor template in Anthropic's claude-for-legal repository deploys with two environment variables and one script:

```bash
export ANTHROPIC_API_KEY=sk-ant-...
export GDRIVE_MCP_URL=...
../../scripts/deploy-managed-agent.sh reg-monitor
```

The script uploads skills, creates the leaf workers, and calls `POST /v1/agents` with the resolved config.

For instructions to the deployed agent, the template ships `steering-examples.json`, which holds three example steering events. The default weekly sweep uses the first. The other two cover a targeted deep check on a specific development and gap analysis on a flagged item. The contractor can start from the first example for routine runs and point the firm to the others for follow-up work.